The controller in a commercial greenhouse sends sensor summaries to Claude, and its host runs a SPIRE version that has no `-output` flag. A developer checking Workload Identity Federation for the Claude API therefore can't request JSON from `spire-agent api fetch jwt`.

On such versions the command prints a labeled block. A short `awk` filter over that default output extracts the line holding the JWT-SVID, the workload's signed identity token, and it takes the place of the `jq -r '.[0].svids[0].svid'` step used with JSON output:

```bash
spire-agent api fetch jwt \
  -audience https://api.anthropic.com \
  -socketPath /run/spire/sockets/agent.sock \
 | awk '/^[[:space:]]*eyJ/{print $1; exit}' \
 | jq -rR 'split(".")[1] | gsub("-";"+") | gsub("_";"/") | @base64d | fromjson'
```

The filter prints the first field of the first line that starts with `eyJ` after optional whitespace, then exits. The final `jq` decodes the payload for comparison with the Anthropic federation rule.